Priya maintains a small web agency's toolchain and wants her own JavaScript to run at particular moments while her team works in Claude Code: once when a session opens, again whenever someone sends a prompt.

A Claude Code mod does this with hooks. A hook is an event handler, meaning a function that Claude Code calls when a named event happens. The events include tool calls, submitted prompts, model requests, and the start or end of a session. Priya registers each hook with the `on(eventName, handler)` function, giving the event's name first and her function second:

```javascript
on('prompt.submit', async ($, e, next) => {
  $.ui.log('A prompt was submitted')
  return next(e)
})
```

Claude Code runs this handler when a prompt is submitted. The mods type declarations list every event name and its exact fields.